Portfolio-rebalance-review, a skill in Anthropic's Claude for Financial Advisors plugin, sorts conditional answers to its save request by whether Claude can meet the condition. The request asks to save the household's holdings as a portfolio in the analytics platform. A yes tied to a proxy security or an exclusion is agreement to the save on those terms. A yes that depends on something Claude can't do, such as deleting the saved portfolio afterwards, is not agreement. The skill then has Claude say in one line that it can't, and continue as if no agreement had been given.